Most 400 errors on a fallback retry come down to an original setting that the fallback model rejects, and editing the fallback entry resolves them. One error has its own path: it is fixed by applying the message-thread rules of client-side fallback, Claude Platform's beta SDK middleware for retrying refused requests on listed models. That error appears as `thread_fingerprint_mismatch`.